Lucía teaches an evening programming class and likes to change the way Claude Code phrases its responses depending on the lesson. Her old handout tells students to run a dedicated slash command in the middle of a session, and she wants to know whether that instruction is still right.

It needs revising. Claude Code 2.1.73 deprecated the `/output-style` command, and `/config` is the command to use instead:

```
/config
```

The timing changed as well. From 2.1.73, output style is fixed at session start, and the stated reason is better prompt caching. A session therefore keeps the output style it began with. Lucía's handout should tell students to choose the style through `/config` and to have it set before starting the session in which they want it to apply.